ssh.bitbucket.org has been treated as Bitbucket Cloud since Claude Code 2.1.335. Sessions name bitbucket.org as their source, `--teleport` matches them, and OpenTelemetry repository attributes report bitbucket.org. On self-hosted runners, the following option now also covers bitbucket.org sources:

```
--git-ssh-rewrite ssh.bitbucket.org
```

Its key therefore needs access to those repositories, and runners should be updated before users' CLIs update.